**I've run BI teams for years, and my guess is that even with a clean semantic layer, Cyera still gets some wrong readings from self-service analytics with Claude. True?**

Yes, and Cyera's VP of AI, Steve Klementowski, said so himself. Cyera connected Claude to a semantic layer over its Snowflake data, and he acknowledged that "even with a great semantic layer the interpretation of data can be off." He named a proliferation of dashboards as another challenge. Klementowski still judged the practice worthwhile. His reasoning was directional: if employees can run their own analysis and get something that helps point them the right way, he finds that amazing. He called it "a very hidden velocity gain for the company."